A children's book publisher is producing a series about one recurring character, and the art director worries that each new illustration and promo video will look slightly different from the last. She needs new work to stay tied to what already exists. fal Agent, the Claude-powered creative agent on fal's generative media platform, offers a way to organize and reuse assets. fal states on its Claude Marketplace listing that users can reference existing images, videos, and other assets from their library to maintain consistency across projects. In practice, the art director points fal Agent at earlier approved artwork and clips in her library when starting a new piece, so each project draws on the same reference material.